A production coordinator's app builds shooting schedules for short films with Claude Sonnet 5.6 (`claude-sonnet-5-6`). The developer wants a slider from "quick draft" to "think it through" and has been looking for the control inside the `thinking` object.

The control is the `effort` parameter of the Messages API, and it lives in `output_config`. Claude Sonnet 5.6 always uses adaptive thinking, where Claude determines when and how much to think and `effort` steers the depth. With the `ant` CLI:

```bash
ant messages create <<'YAML'
model: claude-sonnet-5-6
max_tokens: 16000
output_config:
  effort: medium
messages:
  - role: user
    content: Fit 14 scenes into 4 shooting days.
YAML
```

The slider's stops map to the levels in order from least thinking to most: `low`, `medium`, `high`, `xhigh`, `max`. Support for `xhigh` and `max` depends on the model, so the developer checks the list on Anthropic's Effort page before offering those two.